A billing contact who opens a large invoice and finds no way to enter a card has reached the $50,000 threshold on sales-assisted Claude Enterprise plans. Below that figure, the organization can choose between a credit card and a bank transfer. Once an invoice totals exactly $50,000 or anything higher, only bank transfer is accepted, sent as either ACH or wire, and Anthropic's payment page omits the credit card choice.